A shared Claude artifact that pulls from connected apps runs on each viewer's own connections rather than the owner's. If a viewer can't access one of the data sources, that part of the artifact displays an error instead of the owner's data. One exception exists: a Claude Data dashboard shared with live sharing, which is in beta, shows people in your organization results from your connection.